**Test Auto mode checks on one device, for Bedrock Mantle**

"Test Auto mode checks on one device" is the procedure that confirms a model provider reviews Claude's actions in Claude Desktop's Auto mode. With Amazon Bedrock Mantle, an administrator starts at the step **Start a Code session in Auto mode** and repeats the test for each model that users can select. It passes when the diagnostic report shows a `verdict` line and doesn't show a `no_verdict` line. Run it before Claude Code's built-in safety check ends on February 16, 2027.